Each time the primary thread of a Claude Managed Agents (beta) session asks its advisor model for guidance, the platform starts a thread for the consultation, and that thread ends itself when finished. A client filtering events for these consultations checks two different fields: `agent_name` on lifecycle events, and `from_agent_name` on the `agent.thread_message_received` event that delivers the advice to the primary thread. In both fields the value to match is `anthropic.advisor`.